**Finding the most recently created service accounts**

To see the service accounts that were added to an organization most recently, look at the start of the list rather than the end. Results arrive in order of creation time, from newest to oldest, so the latest accounts are on the first page. That ordering belongs to List Service Accounts, the beta Claude API endpoint at `GET /v1/organizations/service_accounts`, which takes an OAuth access token with the `org:admin` scope.